**Q: Building a "past conversations" screen for my agent app. Does the Claude Agent SDK let me see which sessions exist and what was said in them?**

Both the TypeScript and Python SDKs include functions for this. One enumerates the sessions on disk, and the other reads a session's messages.

| Purpose | TypeScript | Python |
| :- | :- | :- |
| Enumerate sessions on disk | `listSessions()` | `list_sessions()` |
| Read a session's messages | `getSessionMessages()` | `get_session_messages()` |

They are meant for building custom session pickers, cleanup logic or transcript viewers, so your screen fits well. Keep in mind that session files are local to the machine that created them. When a user chooses a conversation to reopen, pass its session ID to `resume` on `query()`.